Mechanics at a regional bus operator ask a tablet assistant about torque values and service intervals. Each question travels with the same lengthy maintenance handbook, and the developer wants the platform to reuse that repeated opening text. Her code reaches Claude through an official OpenAI SDK, and she can't find a setting for it.

The feature she is after is prompt caching, and the OpenAI SDK compatibility layer does not support it. The layer lets OpenAI SDK code call Claude mainly for testing and comparing model capabilities.

To use prompt caching, the assistant has to call the native Claude API. That API provides the full feature set, including PDF processing, citations and thinking alongside prompt caching. She can finish judging answer quality on the compatibility layer, then move the handbook requests to the native API.